**Which command adds a picker, and which makes a bundle**

To turn a local Model Context Protocol (MCP) server into an MCPB bundle that can be distributed, the command to use is:

```
/mcp-server-dev:build-mcpb
```

When the need is instead an interactive widget on the server, for example a contact picker or a confirmation dialog, the command is:

```
/mcp-server-dev:build-mcp-app
```

Both invoke skills from MCP Server Dev, a plugin in the Claude plugin marketplace.